Rashid maintains a factory's in-house control software, and the standard instructions that his modernization tool gives its agents do not fit his unusual technology stack. He asks whether he is allowed to change them and what skills that takes.

The tool is Anthropic's Code Modernization plugin for Claude Code (`code-modernization` in the `claude-plugins-official` marketplace), and it is licensed under Apache 2.0, with the terms in its `LICENSE` file. Its commands, agents and workflows are written in markdown and JavaScript. The plugin's README says to fork them in order to change the prompts or steps for a particular stack. Rashid can therefore make his own fork, edit the markdown and JavaScript files, and adjust both the wording of the prompts and the steps so that they suit the factory's software.